**One shell per thread in cloud environments**

Each thread in a Claude Managed Agents cloud environment has a single shell when the session uses async tools (beta, header `managed-agents-2026-04-01`). Every script that the agent starts in that thread sends its `bash` calls to the same shell. As a result, the working directory and environment variables can persist from one call to the next, including between different scripts. That persistence isn't dependable, because the shell can restart at any time.